**`-skip-network-probe` in `cma-dispatcher`**

`-skip-network-probe` turns the network policy enforcement check of the `cma-dispatcher` preflight from a failure into a warning. That check is not implemented in this version of the CMA dispatcher, so it fails unless the flag is given. Nothing is tested either way, and the operator has to verify by hand that a sandbox pod cannot reach another sandbox pod, `169.254.169.254` or the cluster's API server, and that it can reach the dispatcher at the `-service-host` value.